Every morning, new Parquet files turn up in a bucket used with a Claude-based farm-equipment support bot. The developer on call assumes a teammate left a reporting job running and goes looking for it.

No such job exists. The Terraform setup file for an Enterprise Frontier Safeguards (EFS) customer-held Amazon S3 bucket on Claude Platform creates four S3 Inventory configurations. Each runs daily, includes all object versions, uses Parquet format and delivers to the same bucket.

| Name | Covers | Writes under |
|---|---|---|
| `anthropic-slab` | `slab/` | `inventory` |
| `anthropic-media` | `media/` | `inventory` |
| `anthropic-safeguards-slab` | `safeguards-data/slab/` | `safeguards-data/inventory` |
| `anthropic-safeguards-media` | `safeguards-data/media/` | `safeguards-data/inventory` |

Anthropic's maintenance role reads these reports. The developer leaves the configurations alone, since the bucket configuration must not be edited after applying.